**Q: I've written plenty of C++ but never touched Zoom's Meeting SDK for Linux. How does the transcription bot example start the SDK up?**

The "Transcription Bot (Linux)" guide in the partner-built Zoom plugin for Claude includes `zoom_sdk.h` and `<glib.h>`, declares `USING_ZOOM_SDK_NAMESPACE`, fills an `InitParam` structure and passes it to `InitSDK`:

```cpp
#include "zoom_sdk.h"
#include <glib.h>

USING_ZOOM_SDK_NAMESPACE

InitParam init_params;
init_params.strWebDomain = "https://zoom.us";
init_params.enableLogByDefault = true;
init_params.rawdataOpts.audioRawDataMemoryMode = ZoomSDKRawDataMemoryModeHeap;

SDKError err = InitSDK(init_params);
if (err != SDKERR_SUCCESS) {
    std::cerr << "InitSDK failed: " << err << std::endl;
    return 1;
}
```

Three settings are made: the web domain, logging turned on by default, and heap memory mode for raw audio data. If the result is anything other than `SDKERR_SUCCESS`, the code logs the error and returns 1.